A history teacher wants one group's handout turned sideways to fit a wide timeline, and she asks which documents a differentiated set includes and whether a page can be wide.

In Anthropic's k12-lesson-differentiation skill, the `documents` array of the baseline file `differentiation.json` has four entries. `teacher_plan` has audience `teacher`. `worksheet_group_a`, `worksheet_group_b` and `worksheet_group_c` have audience `student`.

For a wide handout, a document may carry an orientation field:

```json
{"id": "worksheet_group_a", "audience": "student", "orientation": "landscape"}
```

When the field is absent, the document is portrait. The effect depends on how the documents are made. The Word renderer ignores `orientation`, so on the Word path the field will not turn her page. Design pages are laid out that way, so there the handout comes out landscape.